A climbing gym's front-desk assistant, built on Claude Sonnet 5.6, needs to do two things it cannot do from text alone. It must look up a member's punch-card balance in the gym's own database, and it must check class times in a scheduling product whose vendor hosts a remote MCP server, a server that exposes callable tools.

Claude Platform has a feature for each, and they differ in what the developer runs. For the database lookup, custom tools fit: Claude Sonnet 5.6 asks to call the tool, and the gym's code runs it and returns the result. For the scheduling product, the MCP connector fits. It connects Claude to remote MCP servers so that Claude can call their tools, and the developer does not have to run an MCP client. With the first feature the gym writes and executes the lookup, and with the second it avoids operating that client.